Giving a machine-to-machine workload an Okta identity for Claude API Workload Identity Federation takes two pieces of Okta setup. One is an authorization server, either the default or a newly created custom one, that carries an audience, a scope, an access policy and any custom claims wanted for matching. The other, created first, is the service application, whose generated Client ID should be recorded. In the Okta Admin Console, that application is an OIDC app integration of type **API Services**.